A sailing-weather service runs a Claude-based helper for developers who use its forecast feed. The draft scoring list includes "never links to that one boating blog", "is brief", "avoids padding", and "says the feed returns a gust field".

The `/claude-api build-eval` workflow cleans up such a rubric (the criteria a grader scores against) in three ways. A specific complaint is rewritten as its underlying principle, just as "it shouldn't cite Wikipedia" becomes "cites credible sources" with no domain hard-coded. The blog rule gets that treatment. Next, criteria are checked for scoring the same thing twice, which brevity and padding appear to do. Finally, a checkable claim of the form "the API returns field X" is verified against docs or code before it is baked in, because rubrics are as prone to hallucination as any other generated text.